The numbers don't match. At a cookbook publisher on Claude Enterprise, a developer counts how many recipe drafts editors hand to Claude each week, using the upload notifications that reach her server. Editors report attaching far more than her log shows.

Those notifications come from file checks, a beta feature of Inference hooks. File checks send details of files that members upload on claude.ai to the organization's AI security server, the HTTPS service that returns allow or deny verdicts. With **Check files** on, the `file` event fires for a covered file before it is stored; the whole file is included only if an Owner turns on **Send file content**.

Coverage is partial. File checks cover only some uploads on claude.ai, and not every way that content reaches Claude. A gap in her log can therefore be expected, and its total shouldn't be reported as a complete upload count.